**Where the openshell-policy collector runs**

The audit collector in the openshell-policy reference (anthropics/claude-quickstarts), started with `agentpolicy collect-audit`, runs beside the NVIDIA OpenShell sandboxes and not inside them. It reads each sandbox's decisions from the gateway's stream. This placement has two consequences. Nothing that a Claude Managed Agents agent does can rewrite records that were already collected, and no log has to be copied out of a sandbox before that sandbox stops.